**Migration note: enabling `eager_input_streaming` in a Claude API client that already streams tools**

A client that handles standard tool-use streaming on the Claude Messages API needs few changes to adopt fine-grained tool streaming, the mode in which tool input reaches you without server-side buffering or JSON validation. It is available on every model, and you turn it on per user-defined tool with `"eager_input_streaming": true` on a streaming request.

**What stays**

One accumulation contract covers both modes, so a correct event loop carries over as it is:

| Event | Condition | Action |
| --- | --- | --- |
| `content_block_start` | `type: "tool_use"` | `input_json = ""` |
| `content_block_delta` | `type: "input_json_delta"` | `input_json += event.delta.partial_json` |
| `content_block_stop` | the tool block closes | parse `input_json` |

**What needs review**

1. *The parse.* Fragments now leave the server unvalidated, and their concatenation might not be valid JSON. Put error handling around the last row of the table.
2. *The failure path.* Invalid or incomplete input means that the tool cannot be run. Tell Claude about the failure instead, through a `tool_result` block with `is_error` set to `true`. A strict tool call whose block stays open is exempt: it gets no such report, and you leave it out of the next request.
3. *Truncation.* A response can hit `max_tokens` in the middle of a parameter. Read the stop reason, then choose between sending the request again with a higher `max_tokens` and repairing the partial input.

**If you used the beta header**

The per-tool field replaces `fine-grained-tool-streaming-2025-05-14`. While a request still sends that header, tools that leave the field unset also stream fine-grained, so the three review items apply to them as well.